A beekeeping app's agent remembers facts about each hive. The developer is drawing up a settings screen with three layers: the whole notebook, a single note, and that note's earlier revisions. She needs to know which actions each layer can offer.

Memory in Claude Managed Agents (beta) nests in the same three levels under `client.beta` in Python and TypeScript:

| Level | Methods |
| --- | --- |
| `memory_stores` | `create` / `retrieve` / `update` / `list` / `delete` / `archive` |
| `memory_stores.memories` | `create` / `retrieve` / `update` / `list` / `delete` |
| `memory_stores.memory_versions` | `list` / `retrieve` / `redact` |

A store can be deleted or archived, an individual memory can only be deleted, and a memory version allows neither, only `redact`. Go calls the levels `MemoryStores`, `MemoryStores.Memories` and `MemoryStores.MemoryVersions` under `client.Beta`. The SDK sets the `agent-memory-2026-07-22` beta header on these calls.